**Q: I set `enabled` in my plugin's settings file, but my bash script acts as if it never saw the value. How can I find out what it really parsed?**

Turn on tracing and print each stage to stderr. For Claude Code plugin files such as `.claude/my-plugin.local.md`, the plugin-settings parsing guide in plugin-dev (anthropics/claude-plugins-official) suggests `set -x`, then echoing the frontmatter (the YAML between the `---` markers) and the parsed values with `>&2`:

```bash
set -x  # Enable debug tracing
FILE=".claude/my-plugin.local.md"

FRONTMATTER=$(sed -n '/^---$/,/^---$/{ /^---$/d; p; }' "$FILE")
echo "$FRONTMATTER" >&2

ENABLED=$(echo "$FRONTMATTER" | grep '^enabled:' | sed 's/enabled: *//')
echo "Enabled: $ENABLED" >&2

if [[ "$ENABLED" != "true" ]] && [[ "$ENABLED" != "false" ]]; then
  echo "⚠️  Unexpected enabled value: $ENABLED" >&2
fi
```

The last block warns when `enabled` is neither `true` nor `false`.